**At my new company Claude's memory was already on when I joined, but at my last job I had to switch it on myself. Both are Team plans. Why the difference?**

The likely cause is when each organization was created. Memory is the feature that lets Claude carry context from your chats into new conversations, and on Team and Enterprise plans, owners control whether it's available at all.

Where it is available, the starting state depends on the date. In most organizations created on or after October 31, 2026 (Pacific Time), memory starts on for each member, unless that member turned it off before with the same account. In older organizations, memory is off for each member until they turn it on. The rule for newer organizations covers most of them, and some exceptions exist.